The **Fast mode** switch sits in the model menu at claude.ai/code. It is the way to turn on fast mode over Claude Code Remote Control when the session runs in server mode (`claude remote-control`) or in the Desktop app, replacing `/fast on` in those cases. Because the switch applies right away, check the cost first. The session must run Claude Code v2.1.340 or later for the switch to work.